`CLAUDE_CODE_BASH_EDIT_DIFF` is a Claude Code environment variable that governs the diff of the files that changed while a Bash command ran. With `0` the diff is turned off, and with `1` Claude Code records it in every permission mode. The variable takes precedence over the `bashEditDiffEnabled` setting and requires Claude Code v2.1.269 or later.

```bash
export CLAUDE_CODE_BASH_EDIT_DIFF=0
claude
```